One constant named `BETA_HEADER` sits in the config of a plant-nursery chatbot, and the developer wants to know whether it can serve every hand-written call now that the bot is getting a place to store memories.

It cannot, because Claude Managed Agents (beta) splits its `anthropic-beta` value by resource. Agents, environments, sessions, vaults, deployments and deployment runs take one value:

```
anthropic-beta: managed-agents-2026-04-01
```

Memory store endpoints take another:

```
anthropic-beta: agent-memory-2026-07-22
```

The config therefore needs two constants, picked according to the resource being called. Sending both everywhere is not a shortcut: a memory store request that includes both headers returns a 400. The memory value replaces the general one on those requests. The SDK makes this choice automatically, so the rule matters mainly for raw HTTP code.